`docs/community/working-interest-groups.mdx` holds the governance rules for Model Context Protocol (MCP) groups in the reference implementation of SEP-2149 (MCP Group Governance and Charter Template, created 2025-01-15, Final status). These rules are Part 1 of the SEP and define the requirements that all Working Groups and Interest Groups follow. The file is published as the Working and Interest Groups page on modelcontextprotocol.io.